**The DNS-authentication `publish-mcp.yml` workflow**

`.github/workflows/publish-mcp.yml` is the GitHub Actions workflow that publishes a server to the MCP Registry (in preview). In its DNS-authentication form for an npm-based server, it fires on pushed tags matching `v*`, grants only `contents: read`, and pins the publisher tool with `MCP_PUBLISHER_VERSION: v1.8.1`. The job publishes the npm package, installs cosign, checks the downloaded `mcp-publisher` archive against its Sigstore bundle with `cosign verify-blob`, extracts it, logs in, and publishes.

```yaml
on:
  push:
    tags: ["v*"]

jobs:
  publish:
    runs-on: ubuntu-latest
    permissions:
      contents: read
    env:
      MCP_PUBLISHER_VERSION: v1.8.1
```